# A conversation about scopes on a tunneled connector

Two engineers are preparing **Tunnel OAuth configuration**, the Claude Enterprise connector setting that stores OAuth values for an MCP server behind an MCP tunnel.

**Mira:** I planned on dynamic client registration, so we don't register a client ourselves. What does the form need for that?

**Tomas:** A **Registration endpoint**. For our `auth` route it's `https://auth.abc123.tunnel.anthropic.com/oauth/register`. It's mandatory for that approach.

**Mira:** For **Requested scopes** I have `openid docs:read docs:write offline_access`. Spaces between them, right?

**Tomas:** Yes, and those are the scopes that Claude requests at sign-in. Why `offline_access`?

**Mira:** Our authorization server lists it in its metadata. In that case it belongs in the field, because it keeps members connected.

**Tomas:** Agreed. Now compare your list with what Claude will register. It takes the scopes that the MCP server names in its `401` response.

**Mira:** Our `401` doesn't name any.

**Tomas:** Then Claude uses `scopes_supported` from the server's protected-resource document. What's in there?

**Mira:** `openid`, `docs:read` and `docs:write`. There's no `offline_access`.

**Tomas:** That's a problem. With dynamic client registration, every scope that you request has to be among the registered ones. When one isn't, you use your own OAuth client.

**Mira:** So we register a client with the authorization server and note its ID. Can the registration URL stay in the form?

**Tomas:** No. With your own OAuth client, **Registration endpoint** must be blank. Give the Owner the client ID to enter, and set the client's callback URL to `https://claude.ai/api/mcp/auth_callback`.